**Thinking produced while a summary is being built**

Suppose a compaction request on the Claude Messages API summarizes messages 1 to 5 while messages 6 to 8 arrive. After the swap, the history is the summary block followed by messages 6 to 8. For an application that returns thinking blocks to a model with preserved thinking, the validity of the thinking in messages 6 to 8 is conditional: it lasts only as long as the conditions for kept thinking are met. Those conditions apply because background compaction, a beta enabled with `compact-2026-09-04`, treats such messages as kept turns.